**A Claude plugin for interactive myiDecide presentations**

Putting together an interactive myiDecide presentation can involve a script, bespoke slide design, stock video, narration and the wiring of menus. One plugin in the Claude marketplace covers all five of these areas and handles both building a presentation and editing one, working directly in the myiDecide Builder. That plugin comes from iDecide Interactive and is called myiDecide Builder.